A platform engineer named Tomás is drafting a list of Claude Code add-ons for his team. He would rather read the raw list on GitHub than click through an interface, and he wonders where that list is actually stored.

In Claude Code, a marketplace is a catalog of plugins that a repository defines in one file: `.claude-plugin/marketplace.json`. The file isn't a summary of a catalog kept somewhere else. It is the catalog. So Tomás opens the marketplace's repository on GitHub, for example `anthropics/claude-plugins-official` for Anthropic's official marketplace, and opens `.claude-plugin/marketplace.json` there. What he reads is what that marketplace lists. Because the official catalog changes often, he rereads the file when he updates his list instead of relying on a copy he made earlier.